**Mixing application-triggered summaries with threshold compaction**

A developer who already uses threshold compaction or context editing in the Claude Messages API, and wants to add summaries triggered by application code, faces two limits. First, the request that asks for the summary has to leave out `context_management`, because that field can't accompany the `compaction` parameter. Second, once a request includes the signed summary block that was returned, threshold compaction, identified as `compact_20260112`, can't run on it. The application-triggered feature is on-demand compaction, which is in beta and needs the `compact-2026-09-04` header.